**`response.stop_reason` as a branch before parsing (Claude Python SDK)**

`response.stop_reason` decides whether JSON from Claude API structured outputs is usable. The schema travels in `output_config` on `client.messages.create()`. At `end_turn`, the code gathers the `text` blocks and parses the last one. Any other value, such as `schema_enforcement_failed` on models later than Claude 5.5, is reported as no usable output.

```python
client = anthropic.Anthropic()

response = client.messages.create(
    model="claude-opus-5-6",
    max_tokens=1024,
    messages=[
        {"role": "user", "content": "Extract the city: The meetup is in Lisbon."}
    ],
    output_config={
        "format": {
            "type": "json_schema",
            "schema": {
                "type": "object",
                "properties": {"city": {"type": "string"}},
                "required": ["city"],
                "additionalProperties": False,
            },
        }
    },
)

if response.stop_reason == "end_turn":
    texts = [block.text for block in response.content if block.type == "text"]
    print(json.loads(texts[-1])["city"])
else:
    print(f"No usable output: {response.stop_reason}")
```